Owen runs a small IT support firm and watches his software spending closely. He worries that ranking his HubSpot prospects might quietly use up the credits on his data-lookup service.

The lead-triage skill in Anthropic's small-business plugin accounts for this. Enrichment, which means looking up company details from a lead's email domain through Apollo or Clay, is metered, and each row spends credits. The skill tells Claude to state the count and ask once, with wording like: "32 leads have no company on file. Enriching them from their email domains costs roughly 32 credits in Clay. Go ahead?"

Enrichment runs only on a yes for that run. If Owen says no, those rows follow the flat-score ladder, an ordering based on fields such as lead status and job title. The same ladder stands when no lead-data connector is connected.